**Q: I've scripted plenty of the Claude API's organization endpoints. Am I right that a single POST both sets a plugin's installation setting and changes it later, with no separate update call?**

Yes. Set Plugin Installation Setting covers both cases: it sets or changes an organization-owned Plugin's installation setting. Installation settings are what say which members a Plugin is for. The request looks like this:

```
POST /v1/organizations/plugins/{plugin_id}/installation_settings/{target}
```

Each call applies to one of two scopes, the whole organization or one RBAC Group. The Installation Settings resource has just two other endpoints, a `GET` that lists a Plugin's settings and a `DELETE` that removes one, so this `POST` is the call for making a change.